To route a Claude Enterprise MCP tunnel through a forward proxy on Docker Compose, each service that connects through it needs the proxy's address in its environment:

```yaml
environment:
  HTTPS_PROXY: http://proxy.example.corp:3128
```

The `setup` service needs a newly added `environment` key, unless you removed the service in order to use your own server certificate, in which case you skip it. The `tunnel-client` service has the key already, so the line joins it. Both edits are made in `docker-compose.yaml`.